**When one agent calls another in a multiagent session, whose site restrictions win?**

There is no single winner. In a Claude Managed Agents (beta) multiagent session, all the domain lists that apply to a thread are enforced simultaneously on `web_search` and `web_fetch`. For an agent listed in the `predefined_agents` list of `subagents`, three sets of per-tool lists apply:

- the `allowed_domains` and `blocked_domains` in that agent's own configuration
- the lists of any agent that called it
- the current lists of the agent that the session runs

Suppose a listed agent's own `web_fetch` list allows `example.com`, but the agent that called it blocks that host on `web_fetch`. The fetch is refused, because the caller's list binds the called agent as well.